`ai-readiness`, the private-equity skill in Anthropic's anthropics/financial-services repository, stacks every AI leverage point from every portfolio company into one list ranked on three criteria. Dollar impact is the annualized EBITDA contribution, meaning cost out plus revenue lift, net of tool cost. Speed to value is the number of months to the first measurable result. Probability is a discount for data quality, change management risk and management team capability. As a tiebreaker, the skill favors opportunities with less than 18 months of hold period remaining, because those need to move now or not at all.